A moving company's quote-estimating agents run on release 0.15.0, and the operations lead wants each model call to stay identifiable by session after the upgrade. Her instinct is to copy every related line from the old configuration into the new one.

With self-hosted Claude Managed Agents, copying this particular line breaks the upgrade. In releases after 0.15.0, every model call to the Claude API includes the session ID, the agent ID, and the environment ID. The old setting, `inference.attribution`, must be deleted, and so must its environment variable form, `CMA_INFERENCE__ATTRIBUTION`. The server doesn't start if either one is present.

While preparing the copied settings, she searches for both spellings and removes whichever she finds. The IDs she cares about still accompany each call to the Claude API.